Sharing a certificate authority (CA) between, say, two clusters that each run the tunnel stack for Claude Enterprise MCP tunnels starts with creating that CA yourself. An Owner (the Owner or Primary Owner role) then adds it in claude.ai. This is the approach known as your own certificates, and wanting one CA for several clusters is one of the reasons to choose it. A setup token can't serve here, because it doesn't permit that sharing.